Requests intended for your MCP servers can be taken by an outsider who holds a copy of one particular Claude Enterprise credential, the MCP tunnel connect token. Confirmed theft is not the threshold for action. Suspicion that a token was copied is enough, and so is discovering one in a location readable by others. Either trigger, for a connect token or for a setup token, means it is time to run the MCP tunnel leak response.